A tool built to administer both Claude Console and Claude Enterprise (claude.ai) organizations can use the same paths for listing people and sending invitations, because the Admin API's member and invite endpoints serve both types. It must authenticate with a different key for each. Organizing people into groups or reading custom roles works only on the Enterprise side, since the `rbac_groups` and `rbac_roles` endpoints are unavailable to Claude Console.